A smart-home assistant on Claude Fable 5.1 gathers its tools from several device plugins, and they load in a different order each time the server restarts. The developer has started storing each conversation's original tool order in a database, fearing that a shuffled list will cost the assistant its earlier reasoning.

For preserved thinking on the Claude API, that bookkeeping is not needed. The prefix check, which verifies that the context before a replayed `thinking` block is unchanged, is not broken by reordering tools between requests. The light, thermostat and lock tools may arrive in any order.

What must stay stable is the set of plain tools and their full definitions: name, description and `input_schema`. A plugin that changes its description triggers `tool_schema_changed`, and a plain tool that appears or disappears triggers `tool_set_changed`. Either invalidates every thinking block produced before the change.